An MCP (Model Context Protocol) server can be misconfigured, whether it is defined in a project's `.mcp.json` or in the global `~/.claude.json`. To track down such configuration problems in Claude Code, the claude-automation-recommender skill's reference file `references/mcp-servers.md`, part of the Claude Code Setup plugin, points to a debug flag on the command line:

```
claude --mcp-debug
```

The file's stated purpose for this command is identifying configuration issues.